**Someone told me the Anthropic Go SDK is all generated, so any hand edit I contribute gets wiped on the next generation. True?**

That is mistaken on the main point. Most of the Anthropic SDK for Go, though not all of it, is generated code, meaning that a code generator produces it. The CONTRIBUTING.md of anthropics/anthropic-sdk-go says that modifications to the code are persisted between generations, so a manual patch survives when the generator runs again.

The real cost is different: hand edits may result in merge conflicts between manual patches and changes from the generator.